Picture a baseline Claude API configuration whose grades were averaged, set beside a new variant whose grades were added up. The variant's number towers over the baseline although nothing improved. The same illusion can arise when one figure was calculated per rep (per repeated run of a case) and is read as if it were per case. A gain created by either aggregation error is called a phantom breakthrough, and rebuilding the eval's score from each case's `grade` is how to catch it.